A controller at a crypto fund pulls a per-wallet report and worries that tokens the system could not cost might quietly drop out of it. The tres-cost-basis skill in the TRES Finance plugin for Claude Code addresses this in how it has Claude present per-asset results from the `assetBalance` query.

Once every page of results has been fetched, Claude is told to sort the rows into two groups. Group 1 contains assets whose `costBasis` field is not null, meaning cost basis data exists. Group 2 contains assets where `costBasis` is null and `calculatedBalance` != 0, meaning the wallet holds a balance but no cost basis was calculated. The instruction is to always show both groups so that the user sees the complete picture. For the controller, the uncosted holdings appear under their own heading instead of disappearing.